"Search and reference chats" is the toggle that controls whether Claude can search previous conversations. For users on Claude's legacy memory experience, which a small number of Team and Enterprise organizations still use, it sits in the Memory section of Settings > Your Claude, or of Settings > Capabilities in the older Settings layout. Switching it off prevents Claude from searching past chats.